Which argument holds the secret? A Ruby developer adding tasting-note summaries to a coffee roaster's wholesale portal has a token for Amazon Bedrock and no AWS access keys, and she isn't sure how to give it to the client.

Her token is a Bedrock bearer token, an alternative to AWS credentials. Anthropic's Ruby SDK takes it as `api_key:` in `Anthropic::BedrockClient.new`, alongside `aws_region:`.

```ruby
require "anthropic"

client = Anthropic::BedrockClient.new(
  api_key: "your-bearer-token",
  aws_region: "us-west-2"
)

message = client.messages.create(
  model: "us.anthropic.claude-opus-4-6-v1",
  max_tokens: 1024,
  messages: [{role: "user", content: "Summarize these tasting notes: cherry, cocoa, bright."}]
)
puts message.content.first.text
```

`message.content.first.text` returns the reply text. Because the example targets Claude Opus 4.6 on the `bedrock-runtime` endpoint, the SDK version matters. The latest SDK sends API version `2026-10-21` by default, models numbered 4.6 or lower don't support it on Bedrock, and a 400 error can result. Pin the last major version before that API version.